**What format should my backdrop shader return for semi-transparent color?**

*In my Claude Code mod's shader I return `vec4(color, alpha)`. I assumed straight alpha. Is that right?*

It isn't. A shader pass in a Claude Code mod returns premultiplied color, which means the red, green and blue channels are already multiplied by alpha before you return them. Multiply the color first:

```typescript
const color = mix(vec3(0.25, 0.55, 1), vec3(1, 0.45, 0), warm)
const alpha = 0.7 * light
return vec4(color * alpha, alpha)
```

In that snippet `warm` is a number from `0` to `1` that picks blue or orange, and `light` is the brightness computed for the pixel inside the `picture(pixel => ...)` pass. These shaders draw backdrops in the Desktop app's Code tab through the `Shader` element, on Claude Code v2.1.326 or later.